To decide which kind of model suits its menu translations, a food-delivery company totals editor corrections per Claude model family. The script finds the family by splitting each model ID on hyphens and taking the second piece, a guess that depends on every ID being shaped alike.

The Models API states the family outright. On October 1, 2026, `GET /v1/models` and `GET /v1/models/{model_id}` began returning `line`, the model line that each model belongs to. Claude Opus 4.5 and Claude Opus 4.6 both reported `opus`, for example, so their corrections would fall into the same total with no ID parsing.

The script can fetch the list, map each model to its `line`, and group by that value. It has to handle one special case: `line` is `null` for a model that belongs to no line, so such models need a bucket of their own.